Moni is the AI assistant of Lotte Homeshopping, a large Korean ecommerce company that Anthropic's customer case study describes as one of Korea's top home shopping operators. The assistant is powered by Claude, Anthropic's AI model. Its job is to streamline the company's quality assurance (QA) processes and to give 24/7 support to product partners, the businesses whose merchandise passes through QA before it goes live. Lotte Homeshopping specializes in quickly sourcing trendy merchandise and delivering it to customers.